Events from a Claude Managed Agents session (beta) go unread for as long as a simple C# loop is busy with a single tool call. Such a loop finishes each tool run and each approval before taking the next event, which limits it to one call at a time. Giving slow tools and approvals separate tasks frees it to continue reading. The loop in question iterates over a stream opened with `client.Beta.Sessions.Events.WithRawResponse.StreamStreaming(session.ID)`:

```csharp
await foreach (var e in stream.Enumerate())
{
    // handle e.Value; hand slow tools and approvals to separate tasks
}
```